**Q: My cofounder insists we pick our metrics before we have a single user, which feels early to me. Does she have a point?**

She does, according to Anthropic's "The Founder's Playbook: Building an AI-Native Startup," which advises establishing a measurement framework before the first user arrives. It suggests using Claude to set retention benchmarks, activation criteria, and Day 7 and Day 30 targets before releasing the MVP.

The guide's reasoning is that founders who mistake early traction for product-market fit are typically the ones who started tracking data after launch. Their metrics were chosen to assess what was working rather than to surface what wasn't.